At a water utility, everyone calls fetching a meter value a "read," so the developer gave the agent's meter lookup that exact name. The request comes back with a 400 error.

The lookup is a custom tool in Claude Managed Agents (beta, header `managed-agents-2026-04-01`), an operation that the utility's code executes. New custom tools must avoid three kinds of names:

- Anything that starts with `mcp__`
- Anything that starts with `ant__`
- The name of a built-in agent tool: `bash`, `read`, `write`, `edit`, `glob`, `grep`, `web_fetch` or `web_search`

`read` is the built-in tool for reading a file from the sandbox filesystem, so the name is taken. Calling the tool `mcp__read` would fail with the same 400 status. A resource-prefixed name such as `meter_read` breaks none of the rules, and the request can go out again with `"name": "meter_read"`.